Kwame is writing his own Claude Code subagent, a specialized Claude instance with its own tool access, and must decide how much it may touch. The tool access guide in the claude-automation-recommender skill's subagent templates reference, from Anthropic's claude-code-setup plugin, defines three levels, each building on the previous one:

| Access level | Tools | Use case |
|---|---|---|
| Read-only | Read, Grep, Glob | Reviews, analysis |
| Writing | adds Write | Code generation, docs |
| Full | adds Bash | Migrations, testing |

If Kwame's agent only reviews or analyzes code, Read-only covers it. An agent that produces code or documentation fits the Writing level. One that handles migrations or testing fits Full, which amounts to Read, Grep, Glob, Write and Bash together.